Rebuilding a Claude conversation's history from each model's view of it, or deleting thinking blocks at the moment of a model switch, throws the reasoning away for good. Returning to the original model does not bring it back. The deletion is also needless, because the Claude API already skips blocks that the current model cannot read. A diff of consecutive requests reveals the damage as removed blocks, and removals from the middle carry the pattern `predecessor_missing`.